A trucking dispatcher wants fresh load data every morning, and her software vendor turns out to have extensive developer documentation. The build-connector skill in Anthropic's Small Business plugin tells Claude which parts of the API to read, as context rather than a build path. Claude establishes the auth method: OAuth and tokens are fine, while password-only is a problem worth flagging. Rate limits determine whether a daily pull is viable. Claude looks only at the specific endpoints needed, checks whether writes are supported, which determines what is possible and what gates are needed, and reads the changelog to see how often the API breaks. SDK docs, tutorials and marketing pages are skipped. The skill stresses checking early whether the owner's plan includes API access, because that access is frequently gated to higher tiers.